Nadia, a freelance developer, asked her coding assistant to add a simple newsletter checkbox to a client's form and walked away. She returned to find a full preferences system she never wanted, and one existing field had stopped saving.

She was using Claude Code, and like any tool, Claude Code isn't perfect. It might misunderstand your intent, introduce a bug, or over-engineer a solution, meaning build something more elaborate than the task needs. Nadia's form shows an over-built result and a new bug. Staying in the loop helps catch these mistakes early. Next time she follows the work as it happens. Claude Code's permission modes help here, since she can have Claude Code ask her before running commands or making changes, which gives her a moment to correct course.